**Updating `environment_id` in the Claude Tag API gave me a 404 for one ID and a 400 for another. What's the difference?**

The two codes point to different problems with the ID you wrote. In the Claude Tag API (beta, Claude Enterprise only), `environment_id` says where sessions run, and it's checked when you write it. A `404` comes back for an environment or self-hosted runner pool that your organization doesn't have, so check the ID for mistakes. A `400` comes back for an environment that has been archived; the setting accepts only active environments, so choose an active one. Restricted pools follow separate rules beyond these two cases.